**Our admin just added Amplitude to Claude Tag, but I'm in the middle of a long thread from earlier. Do I have to start over in a new thread to get analytics numbers?**

You can stay where you are. A thread that already exists doesn't pick up Claude Tag's Amplitude connector automatically, so tell Claude to use Amplitude by name, for example `@Claude use Amplitude to list a few of our event types.` New threads are different: they pick up the connector on their own, with no special wording. In both cases, the thread has to be in a channel where the Amplitude connector is on.